Where does the access token go? A Go developer building a podcast-scheduling assistant looks through the agent definition and finds only a type, a name and a URL for the calendar service, with no field for a secret.

In Claude Managed Agents (beta), the MCP connector keeps Model Context Protocol server credentials out of the agent definition on purpose. They live in vaults, which are collections of credentials registered one time and then referenced by ID. The vault IDs are passed when a session is created, so the agent stays reusable and each session authenticates with its own credentials.

The session parameter is `vault_ids`, and its spelling depends on the SDK:

| SDK | Name |
| --- | --- |
| Python | `vault_ids` |
| Go | `VaultIDs` |
| Java | `vaultIds` |
| PHP | `vaultIDs` |
| C# | `VaultIds` |

This developer sets `VaultIDs` on session creation.